Reading response headers in Python is how an application on Claude Platform on AWS captures both request IDs for a call. The `x-amzn-requestid` header has the AWS ID and `request-id` has the Anthropic ID.

```python
from anthropic import AnthropicAWS

client = AnthropicAWS()

response = client.messages.with_raw_response.create(
    model="claude-opus-5-6",
    max_tokens=1024,
    messages=[{"role": "user", "content": "Write a haiku about rain."}],
)

aws_id = response.headers.get("x-amzn-requestid")
anthropic_id = response.headers.get("request-id")

message = response.parse()
print(aws_id, anthropic_id, message.content)
```

Parsing the response afterward yields the message itself. Header access comes from calling `create` through `with_raw_response` on the beta `AnthropicAWS` client.